Changing the role on a Plugin share in claude.ai re-grants the share, which moves its timestamp to the moment of the change. For a Claude Enterprise organization reading shares through the Claude Plugins API, the time shown is therefore not always the time of the original grant. For a share whose role was never changed, it is the time the share was given. The timestamp in question is `granted_at`, on each PluginShare that `GET /v1/organizations/plugins/{plugin_id}/shares` returns.